A solo planner downloaded a file of a client's private holdings from Addepar and hands it over while building a meeting brief. He wonders whether his upload overrides the live data or is handled differently.

Under the alts-brief skill in Anthropic's Claude for Financial Advisors plugin, an export follows the same rules as a read, the skill's term for a data pull from a connected platform. It goes through the same four-case order: a field only one side returns, differing as-of dates, agreement at one date, and conflict at one date. It also faces the same test of whether two names are one fund, and the same as-of comparison. The labeling differs. Its figures are marked as that platform's export, for example "per the Addepar export", not as a read, and Addepar's entry in the brief's Sources list still gives what its read returned.